**Decision guide: which way to change policy in the OpenShell quickstart**

The NVIDIA OpenShell quickstart for Claude Managed Agents (anthropics/claude-quickstarts) gives each session its own sandbox, created by `on-work.sh` from `policy.yaml`. The right way to change policy depends on what is changing and which sandboxes should receive it.

**You want to try a network rule on one existing sandbox.** Use `openshell policy update`, which handles network rules only and touches only the sandbox named in `$sandbox`:

```sh
openshell policy update "$sandbox" --rule-name example --binary /usr/bin/curl --add-endpoint example.com:443:read-only:rest:enforce
```

A running sandbox gets the rule within about ten seconds, and a stopped one gets it at its next start. The rule persists across stop and start; `openshell policy update "$sandbox" --remove-rule example` takes it out.

**You want every new session to have the rule.** Add it under `network_policies` in `policy.yaml`. This is the YAML that OpenShell stores for the command above:

```yaml
  example:
    name: example
    endpoints:
      - host: example.com
        port: 443
        protocol: rest
        enforcement: enforce
        access: read-only
    binaries:
      - path: /usr/bin/curl
```

Existing sandboxes are unaffected, because `on-work.sh` reads the file only when it creates a sandbox.

**You want to change `filesystem_policy`, `landlock` or `process`.** No command alters these on a sandbox that has started. Edit `policy.yaml` and create a new session.

**OpenShell has drafted a rule for you.** `openshell rule get "$sandbox" --status pending` shows rules drafted from blocked connections, and none applies until a person approves it. The `openshell-sandbox` setup skill treats the list as a summary of what was blocked. It says not to approve a draft to make the demo pass and to keep the gateway's approval mode on manual.